**Plugin settings that any repository can contribute**

Although at most one repository supplies project settings to a multi-repository Claude Code self-hosted session, two keys can arrive from every repository's `.claude/settings.json`: `extraKnownMarketplaces` and `enabledPlugins`. This holds for sessions that aren't project threads. An operator of a self-hosted environment (public beta, Team and Enterprise) who doesn't want repositories to supply them can have Claude Code ignore the pair, though ignoring `enabledPlugins` needs v2.1.323 or newer. The way to do it is to launch the runner with `--trust-workspace false`.